A lawyer at a mobile app studio is closing out a project with an outside developer. She has the agreement in one hand and the delivered code in the other. She wants to see who owns what under the contract and what the borrowed libraries' licenses ask for.

Two commands in the IP Counsel Plugin, part of Anthropic's claude-for-legal repository, split that work:

```
/ip-legal:ip-clause-review [file]
/ip-legal:oss-review [repo / file list]
```

The clause review takes the agreement file and examines its IP clauses: assignment, license grant, IP indemnity and OSS reps, where OSS means open source software. The OSS review takes a repository or a list of files and checks open source license compliance, covering copyleft obligations, attribution and license compatibility. She gives the contract to the first command and the code to the second.